Lightweight layers for validation, context scoping and quality checks make up the thin, multi-layered harness (orchestration layer) that LG CNS places around Claude Code. The aim is to preserve Claude's ability to reason while giving enterprise projects the stability they require. A thicker design meant to block every possible failure would limit the model's performance and use more tokens, in the view of Hyosup Bae of LG CNS, whose advice was "Trust the model."